**Canceled MCP elicitations and a missing billing dialog in Claude Code**

Two symptoms can share one cause in Claude Code v2.1.319 and later. First, MCP elicitation requests get canceled whenever no `Elicitation` hook responds to them. Second, the dialog carrying the notice about billed classifier requests never opens, and actions depending on those requests are denied. Both follow from turning on `permissions.denyInsteadOfPrompting`, the setting meant for sessions where nobody is present to answer.